The Unleash Feature Flags plugin for Claude Code comes with its own Unleash MCP server. The server is bundled with the plugin and backs its skills for managing feature flags. In the plugin's Claude marketplace listing, the MCP component carries the label "Runs on your computer", meaning that it runs locally on the user's machine.